Not every Claude model in Microsoft Foundry can be deployed on Azure infrastructure or in the US Data Zone. For either of those, the model has to be one that is hosted on Azure. One model that falls outside that group is offered solely with Anthropic hosting and also carries a data retention requirement to check ahead of deployment: Claude Opus 5.6, whose ID is `claude-opus-5-6`.